SPIRE's OIDC Discovery Provider publishes two things for a trust domain: `/.well-known/openid-configuration` and a JSON Web Key Set (JWKS) endpoint for the domain's JWT signing keys. It runs as a standalone helper. Once it is up, a JWT-SVID (a SPIFFE identity issued as a signed JSON Web Token) can be validated the same way as any OIDC token, and its discovery URL can be registered as a federation issuer in Anthropic's Workload Identity Federation for the Claude API.